`display` is a field of the `thinking` object in the Claude Messages API that sets which text the response's thinking blocks hold. Its values are `"summarized"`, `"omitted"`, `"updates"` and `"titles"`, and the last two need beta headers. The field doesn't change what Claude generates, what is billed, or the signature, and its value can change between requests.

```json
{"thinking": {"type": "adaptive", "display": "omitted"}}
```